An engineering manager at a small game studio missed a spring session on using an AI coding tool through Google Cloud. He wondered whether a later showing would contain new material, and whether anyone would be around to take his questions.

The listing for "Ship Code Faster with Claude Code on Vertex AI" on claude.com settled both points. The event was offered as pre-recorded, and its note read: "This is a rebroadcast of our April 2 session." The presentation was therefore the same one he had missed. For questions, the listing stated that "Anthropic team members will be in the chat live to answer your questions." So during the rebroadcast he could watch the April 2 recording about Claude Code on Vertex AI and put his questions to Anthropic staff through the chat.